**Telemetry exports stop after a credential rotation in Terraform**

Exports from an OpenTelemetry destination can end after a failed rotation with the Anthropic Terraform provider on the Claude API. The sequence starts with an apply, run with an organization-scoped personal or service account key, that tries to replace the destination's credentials. When the API refuses that key, the previous credentials remain on the destination, and revoking them in the observability platform halts the exports. Give the provider block a credential with `org:admin` for such changes, and likewise for changes to workspace members and external keys.